**I just installed Anthropic's Enterprise Search plugin and noticed it has a digest skill. When would I reach for it?**

The description of the digest skill in the Enterprise Search plugin (repository anthropics/knowledge-work-plugins) names three situations. The first is catching up after time away. The second is starting the day and wanting a summary of mentions and action items. The third is reviewing a week's decisions and document updates, grouped by project. In each case the skill has Claude generate a daily or weekly digest of activity across all connected sources, which are the tools such as chat, email and cloud storage that you have connected.